`find-waiting-leads`, a skill in the Lead Follow-Up for GoHighLevel plugin from MakeBox, finds GoHighLevel leads who are waiting for an answer. For each lead it gives the last message and how long that lead has waited. It is meant for questions about who is waiting, whom the user forgot to answer, or unanswered messages.